**Descript as a Claude plugin: an overview**

Descript appears in the Claude marketplace as a plugin, at claude.com/marketplace/plugins/descript-descriptinc. Its listing describes it as a video and podcast editor that a person directs from Claude.

The work starts with a description. The user says what result they want, and the listing offers three examples of such requests: cleaning up a podcast episode, cutting an interview down to its best moments, and turning a webinar into short social clips.

Five kinds of editing are attributed to Descript in the listing. It can transcribe recordings, remove filler words and retakes, improve audio, add captions, and apply brand styles.

Once the edit is done, the project can go in three directions. The user can publish the video. They can export captions or a timeline for use in another editor. They can also open the project in the Descript editor and finish it by hand.

Under the heading "What's included", the listing names six components:

- article-to-video
- batch-edit-recordings
- create-clips
- create-social-ad
- edit-podcast-recording
- edit-talking-head-video

Taken in order, a session with the Descript plugin runs from a stated request in Claude, through edits such as transcription, cleanup and captioning, to one of the three exits: publishing, exporting, or manual finishing in the Descript editor.